**Test plan: proving that a Claude API agent only appends**

These cases target an agent on a Claude model with preserved thinking, where edits to content already sent can invalidate the thinking after them. Set `prefix_mismatch_behavior` to `"error"` so that a prefix check failure surfaces as an error.

**Case 1: a tool known from the start is released late.** The first request declares all tools, with `defer_loading: true` on `publish_post`. Assert that `tools` is identical on later requests and that the release is a system message containing:

```json
{ "type": "tool_addition", "tool": { "type": "tool_reference", "name": "publish_post" } }
```

Assert that withdrawal names the tool in a `tool_removal` block. Either beta header passes: `inline-tools-2026-09-15` or `mid-conversation-tool-changes-2026-07-01`.

**Case 2: a tool appears, or its schema changes, mid-conversation.** Assert that a `role: "system"` message carries a `tool_addition` block whose `tool` has type `tool_definition`, with `name`, `description` and `input_schema` inside `definition`. The request must include `inline-tools-2026-09-15`.

**Case 3: a new tool on a platform lacking that header.** Assert that the tool is added at the end of `tools`, deferred, and then offered by name under `mid-conversation-tool-changes-2026-07-01`. Appending a deferred tool isn't a change, so no error is expected.

**Case 4: an oversized result.** Feed in a large chart image and a long log. Assert that downscaling and truncation happen before the first send, and that later requests repeat the same content. Code that clears, shortens or re-encodes it afterward fails the case.

**Case 5: old results need to go.** Assert that the agent uses context editing, sending `context_management` with a `clear_tool_uses_20250919` edit and the beta header `context-management-2025-06-27`. This clears old tool results along with images inside them.